Historical or completed data and a single simple, verifiable answer are what four model questions for MCP server evaluations have in common. They differ in the kind of difficulty: synthesis across multiple data types for a CRM MCP, multi-step aggregation for an Issue Tracker MCP, context understanding without keyword matching for a Project Management MCP, and multi-hop deep exploration for a GitHub MCP. The last asks for the primary language of a repository archived in Q3 2023. These are the "Good Questions" examples in the evaluation guide of Anthropic's mcp-builder skill (anthropics/skills repository).